# Comparison: Three Claude Cowork Projects at Zapier

Anthropic's customer Q&A with Zapier covers three teams that adopted Claude Cowork soon after launch and took it in very different directions. The interviewees were AI Automation Engineer Larisa Cavallaro, Senior Manager of Influencer Marketing Matt Brown and Head of Product Marketing Joe Stych. Their projects, as they described them, differed in purpose, data and output.

**Purpose.** Cavallaro asked Cowork to identify operational bottlenecks across engineering. Brown wanted reach, views, clicks and conversions visualized against quarterly goals. Stych needed a revised homepage aligned to new positioning.

**Data.** Cavallaro connected the employee org database, Slack channels, team documentation and Jira, and the analysis drew on a Databricks warehouse connecting 11 source systems. Brown's project centers on a Zapier Table with one row per influencer investment, enriched by a web scraper for view counts, the Bitly API for click-through data, and Databricks for downstream conversion and product-upgrade metrics. A Zap turns that table into a JSON feed for the front end. Stych's project started from the existing homepage.

**Claude's work.** For Cavallaro, Claude ran 15 SQL queries in one session over live data from GitLab, Jira, Productboard, OpsLevel, Jellyfish and incident tracking. For Brown, it handled chart design, JavaScript and HTML generation, layout and debugging, and he confirmed each iteration before deployment. For Stych, it opened the live page in Chrome and identified the core page modules.

**Output.** Cavallaro received an interactive dashboard. Brown deployed a live, daily-updated dashboard on GitHub Pages. Stych had an HTML mockup in about 15 minutes and shared it with Zapier's CMO and CEO, who could evaluate copy direction and page structure before deeper production work.